At a small marketing agency, Tomás has been pasting the password of an analytics tool into his instructions whenever Claude has to pull campaign numbers. He is tired of repeating it and would rather the session simply be able to call the tool.

A Claude Tag Bundle credential fits. It is a secret that a Bundle holds for an outside service. When a session sends a request to that service, Claude Tag adds the credential to the request, and it does not give the secret to the session itself. The session works with the analytics tool without ever holding the password.

An administrator stores it once through the beta Claude API endpoint `POST /v1/organizations/claude_tag/bundles/{bundle_id}/credentials`, naming the tool's host in `allowed_hosts` and the secret in `auth`. In an Anthropic-hosted environment, Claude's fetch tool and GitHub API requests and Git operations are not covered.